# How to turn off Claude Code prompt caching for an organization

Prompt caching lets the API reuse the part of a Claude Code request that it has already processed, so only the changed content is fully processed on each turn. Claude Code manages it automatically. Switching it off is occasionally useful when debugging caching behavior with a specific model or provider, and an administrator can do so for a whole organization through managed settings.

**1. Pick the variable.** `DISABLE_PROMPT_CACHING` disables caching for all models. Narrower variables exist, but those for Sonnet and Opus (`DISABLE_PROMPT_CACHING_SONNET` and `DISABLE_PROMPT_CACHING_OPUS`) cover only your default version of that model. The organization-wide off switch is the general variable.

**2. Add it to `managed-settings.json`.** Place the variable inside the `env` block and give it the string value `"1"`:

```json
{
  "env": {
    "DISABLE_PROMPT_CACHING": "1"
  }
}
```

**3. Expect the trade-off.** Caching is what makes Claude Code faster and more cost-efficient. With no cache, the API reprocesses the full history on every turn. That history consists of the system prompt, the project context, and every earlier message and tool result.

**4. Confirm that "off" is the policy you want.** The `env` block of managed settings offers administrators two caching controls. `DISABLE_PROMPT_CACHING` turns caching off, while `CLAUDE_CODE_PROMPT_CACHE_TTL` determines how long the main conversation's cache lasts. If the concern is the cache's lifetime, set the second variable instead of the first.